# Reply to a colleague: your OpenAPI schema and the Claude TypeScript SDK

Hi Devon,

You asked whether the schema generated from our OpenAPI spec can drive structured outputs, the feature that makes Claude's response follow a JSON schema. It can, and you don't need to install Zod. Import `jsonSchemaOutputFormat` from `@anthropic-ai/sdk/helpers/json-schema`, give it the plain schema, and call `parse()`:

```typescript
const response = await client.messages.parse({
  model: "claude-opus-5-6",
  max_tokens: 1024,
  messages: [{ role: "user", content: "Reserve the Oak room for the design sync." }],
  output_config: { format: jsonSchemaOutputFormat(generatedSchema) }
});
```

The API returns a response that conforms to the schema. Three details affect your code.

First, the editor will show `response.parsed_output` as `unknown`. Automatic inference happens when a schema is declared with `as const`, and an imported or generated schema like yours doesn't get it.

Second, the helper transforms your schema before sending it, in the same way `zodOutputFormat()` does. That is the default. If you want the API to receive exactly what the generator produced, write `jsonSchemaOutputFormat(generatedSchema, { transform: false })`.

Third, nothing in this helper validates the response, which is where it differs from `zodOutputFormat()`. Suppose the spec gives `attendees` a `minimum`. The API doesn't support that constraint, and `jsonSchemaOutputFormat()` won't catch a value that breaks it, so the booking handler has to check the number itself.

Before you send anything, clean up the generated schema. Set `additionalProperties` to `false` on every object, remove unsupported features (they return a 400 error), and drop keywords that aren't part of JSON Schema, such as OpenAPI's `nullable`.

Best,
Ines